Legacy COBOL migrations and microservices transformations mark the two ends of the modernization work that leading enterprises are accelerating with agentic AI, as Anthropic and Deloitte describe it. The two companies take up this topic in a joint webinar that can be watched on demand. That session carries the title "Transform Legacy Systems into Strategic Assets: Code Modernization with AI."